**Who actually writes the compaction summary?**

*Is some separate background model doing the condensing? And since my request lists a `deploy` tool, might it get invoked along the way?*

The model named in your request writes it. In on-demand compaction, the Claude Platform beta (header `compact-2026-09-04`) triggered by `"compaction": {"type": "summarize"}`, the summarization call takes four things from the request you sent: the model, the system prompt, the tools and the thinking settings. A request for `claude-opus-5-6` is therefore summarized by `claude-opus-5-6` under your own prompt.

Your `deploy` tool stays idle. The call reads tool definitions, but it never runs a tool, so there is no reason to remove them. Send the same tools that the rest of the conversation uses.